**Decision Guide: When to Ask Claude for a Tradeoff Chart**

A tradeoff chart is a plot that Claude draws in a Claude.ai chat so that several variables of a decision are visible together. Four questions help determine whether to ask for one and how.

*Does re-sorting keep changing the answer?* If so, the chart fits. Any one sort order reveals a single dimension and conceals the rest. In Claude Academy's "Work through grant options in chat" use case, Claude puts odds, award, deadline and effort for every funder into one view, where a researcher can filter, try scenarios, ask for a prioritization and arrive at a shortlist.

*Is the decision about something other than grants?* The method still applies. Staffing and roadmap priority are two examples, and so is any other choice with several variables that refuses to sort cleanly by one column.

*Can you state the tension in a phrase?* Put that phrase in the prompt. Wording such as "long shots for big money versus safer bets" names the conflict outright, which is what produces a chart where the tradeoff is laid out in space and all dimensions show at once.

*Do you have the data in a file?* For a grant chart, no attachment is mandatory. Attach a spreadsheet of amounts, rough success rates and deadlines when the chart should reflect your real pipeline. Otherwise describe the landscape, and Claude can populate the chart from its knowledge of the major programs.